To keep old files from expiring, a developer at a real estate listings site plans to send a "hello" message to every dormant session once her agent is running again. The agent lives on a self-hosted Claude Managed Agents server and has been paused for several days.

Her workaround comes too late, because a session past its idle limit can lose `/workspace` soon after the unpause. A message can also make an interrupted tool call run again.

The idle time has a direct reset. An administrator sends an update session request with no changes to each session that is idle or `paused`. For a paused agent, timing matters: wait until the agent's status is `paused`, which differs from `pausing`, and send the requests just before unpausing. In the Python SDK, the empty update is `client.beta.sessions.update(session.id)`.